Label deference is a bias to guard against when a Claude Platform eval uses an LLM judge, a model that scores or compares responses. The term describes a judge deferring to the label attached to a response. It is avoided by withholding that information: the judge is not told which response is the "reference", the "baseline" or the "human" one.